A newly hired assistant professor has an empty lab, a long list of possibilities and no idea where to begin. The Goldilocks Test, Phase 3 of the Parameter Fixation Strategy in the scientific-problem-selection skill of Anthropic's Bio-Research plugin, describes her state as having too few fixed parameters, that is, 0–1 very broad project-defining choices. Its signs are feeling paralyzed about where to start, a very generic statement such as "Do impactful work in...", avoiding commitment and decision fatigue. The test defines "just right" as 1–2 well-chosen parameters. She can check a candidate constraint by asking whether it gives her creative constraints, whether she can articulate why this one matters, whether alternatives exist if one approach fails, and whether it energizes her.